The client for a translation agency's project agent runs on cheap servers that can be reclaimed without notice. Its developer keeps a list of pending tool calls in memory, and each time a server vanishes, the replacement has no idea which calls were answered.

Claude Managed Agents sessions hold that information already. A session's events include each `agent.custom_tool_use` (the agent calling a tool in the client's code) and the `user.tool_confirmation` and `user.custom_tool_result` events sent in reply. Anthropic's TypeScript reference custom tool loop keeps each call's state from the session's own events and reads the history when it starts. This is why it can reconnect after a dropped stream or restart in a new process.

One consequence needs design work. A tool that was in progress when the process died runs again after the restart, so a tool such as "assign translator" has to tolerate being repeated.